Denying an uploaded copy of a code file might still leave its text going through. The reason is that the Claude app can read plain text and code files on its own and include their text in the message, the usual behavior in the unified Claude experience. That text, like anything pasted or spoken, may be stored ahead of the AI security server's answer. It receives no file check, the Inference hooks upload screening for claude.ai that Claude Enterprise organizations have in beta.